**To get more work out of a finished subagent, does Claude have to launch it again with the `Agent` tool? And what if Claude was the one that stopped it?**

A new `Agent` invocation isn't needed. In Claude Code, when Claude sends a message to a completed subagent with the `SendMessage` tool, that subagent can resume in the background.

The same holds for a subagent that Claude stopped with the `TaskStop` tool, with one condition: the stopped run must have exited first. Subagents that you stopped yourself, with `x` in `/tasks` or an SDK `stop_task` request, are treated differently. They don't auto-resume, and Claude Code refuses Claude's message to them.